Setup for offering Enterprise Frontier Safeguards (EFS) to customers reaches the Claude Console only after a hand-off from another site. There, a company that hasn't yet done so accepts the current terms, which extend to its own EFS use as well as to use by its customers, and then works through setup steps. Other terms cards belong to separate agreements. The site is the Verification Portal (portal.anthropic.com), and the card to use is **Enterprise Frontier Safeguards**.